**Worked example: starting a Checkout.com integration with the Checkout.com MCP**

Suppose a developer is about to build an integration with Checkout.com and has the Checkout.com plugin from the Claude marketplace. Its listing describes the Checkout.com MCP as giving direct access to documentation, guidance and operational tools, both for onboarding and for investigating payments in natural language. This example follows the onboarding side.

The first decision is which integration path to take. The developer describes the use case and the tech stack to the AI agent and asks it to use the Guide tool, `developer-documentation___guide`. Helping to choose the best path for a given use case and stack is the purpose that the listing assigns to this tool.

With a path chosen, the developer needs details. The listing says that users can search the docs, browse API schemas, read integration guides or troubleshoot issues directly from their code editor, so the developer can read a guide and check a schema from the editor where the code is being written.

The Guide tool is one of eight developer documentation tools. The other seven can be grouped by the verb in their names:

- Search: `developer-documentation___api_search`, `developer-documentation___docs_search` and `developer-documentation___support_search`
- Fetch or get: `developer-documentation___docs_fetch`, `developer-documentation___get_operation` and `developer-documentation___get_schema`
- List: `developer-documentation___list_operations`